**Why Claude Code checks its work after acting**

After someone types a request into Claude Code, it does more than write a reply. It first collects the context the task requires. Next it acts on that context, perhaps by changing a file or executing a command. Finally it looks at the outcome and judges whether the original prompt's goal was met. This sequence of gathering, acting and verifying, started by the user's prompt, is called the agentic loop.